Claude in Chrome, whose session coverage in the Compliance API is in beta, can produce three kinds of record. A given conversation may be a local session (the family for sessions on users' machines), a remote session (the family for sessions in the cloud), or a chat. The classic side panel and scheduled shortcuts, running on the user's machine, yield local sessions with the `product_surface` identifier `claude_in_chrome`. The session endpoints are restricted to Claude Enterprise organizations.